**Why the admin console alone can't deliver a local organization mod**

Settings sent from the claude.ai admin console can tell Claude Code where an organization's mod lives, yet the files themselves have to reach each machine another way. That job belongs to device management, which places the folder at an identical path everywhere. Permissions matter because a mod is a plugin that runs code inside Claude Code: whoever has write access to the folder or any parent of it could rewrite that code, so only an administrator should have it. The folder deployed this way is the organization's directory marketplace.